A valid credential doesn't guarantee that a browser's direct, cross-origin (CORS) request to the Claude API succeeds. If a setting on the organization or workspace blocks browser requests, the API answers with status 401 and the error `authentication_error`. The opening words of the message identify this case:

```
CORS requests are not allowed for this Organization
```